Having set up a Discord bot before, Priyanka, a community theater manager, expects to invite her new bot to a server and look up her own ID number. She can't find either step.

The Telegram plugin for Claude Code has neither in its default pairing flow for a single-user DM bot. Telegram bots accept direct messages immediately, so unlike Discord there is no server invite step. Pairing, the process that links her Telegram account to the session, handles the user-ID lookup, so she never touches numeric IDs.

With Claude Code running with `--channels`, Priyanka DMs her bot, and it replies with a 6-character pairing code. In her Claude Code session she runs this, with her code in place of `<code>`:

```
/telegram:access pair <code>
```

Her next DM reaches the assistant.